**When the schema is too large for every prompt**

A small database can have its full schema pasted into each prompt that asks Claude to write SQL. As a database gains size and complexity, repeating the entire schema per request stops being practical. The alternative is to look up, for each user question, only the schema details that are most relevant to it and to supply those. The Claude Cookbook's "Text to SQL with Claude" guide, published September 23, 2024, uses this dynamic retrieval approach under the name Retrieval Augmented Generation (RAG).